Before every question, a school-uniform supplier's PHP assistant pastes its entire inventory list into the prompt so that Claude can say what is available. The developer has now written definitions for a lookup tool and wants Claude to have them while replies keep streaming.

In the Anthropic PHP SDK (v0.5.0 or later, which named arguments require), tool definitions go into a streaming request through the named `tools` argument of `createStream`. Here `$tools` holds those definitions:

```php
$stream = $client->messages->createStream(
    model: 'claude-opus-5-6',
    maxTokens: 64000,
    tools: $tools,
    messages: [['role' => 'user', 'content' => 'Check the stock level of item A-100']],
);
```

Feeding the events to `MessageAccumulator`, the SDK's helper for building the complete message, yields the parsed tool input. Input that is not valid JSON comes back empty, so the assistant validates it before running the lookup.